**Q: I assumed the MCP task handle would sit in a nested object. What does the JSON actually look like?**

The task fields sit directly in `result`. SEP-2663, the MCP Tasks Extension proposal (created 2026-04-27, Final), gives this example `CreateTaskResult`, the asynchronous reply to an ordinary `tools/call` request for a `get_weather` tool:

```json
{
  "jsonrpc": "2.0",
  "id": 1,
  "result": {
    "resultType": "task",
    "taskId": "786512e2-9e0d-44bd-8f29-789f320fe840",
    "status": "working",
    "statusMessage": "The operation is now in progress.",
    "createdAt": "2025-11-25T10:30:00Z",
    "lastUpdatedAt": "2025-11-25T10:40:00Z",
    "ttlMs": 60000,
    "pollIntervalMs": 5000
  }
}
```

`taskId` and `status` appear beside `resultType`. `ttlMs` is the time-to-live from creation and `pollIntervalMs` is the suggested polling interval, both in milliseconds. The example reflects the design as accepted; the current MCP specification is authoritative for later changes.